**Pattern 2: Opaque void* Pointers**

Pattern 2, Opaque void* Pointers, hides native types from managed headers in a C++/CLI wrapper. It appears in the Zoom plugin's UI Integration Guide for Zoom Video SDK Windows, in Anthropic's knowledge-work-plugins repository. Native objects are stored as `void*` members in the `.h` file and cast back to their real types with `static_cast` in the `.cpp` file. The guide's reason is that native SDK headers often have complex dependencies. Including them only in the `.cpp` file prevents header dependency leaks and compile errors in consuming C# projects.

```cpp
// In .h file - use void* to hide native types
private:
    void* m_pNativeSDK;     // Actually INativeSDK*
    void* m_pNativeSession; // Actually INativeSession*
```